An associate joining an acquisition midway opens the shared review spreadsheet and sees several tabs along the bottom. He needs to know where to find the answers, where the problem cells are collected, and what each column is supposed to mean.

Workbooks produced under the Google Sheets spec of the tabular-review skill, in the corporate-legal plugin of Anthropic's claude-for-legal repository, contain four sheets that mirror the skill's Excel output:

- `Review` is the main grid.
- `Flags` has one row per flagged cell.
- `_schema` holds the column definitions taken from `.review-schema.yaml`.
- `_summary` gives counts, the flagged columns and a verification reminder.

He would read the results in `Review`, work through the problem cells in `Flags`, look up a column's definition in `_schema`, and check `_summary` for the overall picture.